**Briefing: Claude Cowork and enterprise rollout, as Quantium sees it**

*Context.* Claude Cowork is Anthropic's product that gives Claude access to local files and lets it complete tasks autonomously, bringing agentic capabilities to non-technical knowledge work. Quantium, an Australian AI and data analytics firm that has rolled Claude Enterprise out to its 1,200 employees, was asked in a customer Q&A with Anthropic where Cowork fits for it and what holds back wider enterprise adoption. Justin Spratt of Quantium answered.

*Demand.* Spratt called demand for Cowork "enormous." He said that every CIO (chief information officer) and CISO (chief information security officer) Quantium talks to is asking about it.

*Quantium's position.* At the time of the interview, Quantium had not described the question as settled. Because Cowork had become more capable, Spratt said, the firm was carefully weighing how to balance that capability against its trust obligations. He named identity management as one of the major components under consideration.

*The prerequisite.* A good rollout, in Spratt's account, depends on work by administrators. Admins have to actually set up roles for knowledge workers so that agents can act autonomously. He treated this mapping as the step that unlocks the rest: once it exists, he said, the information security guardrails fall into place.

*Summary for readers.* Spratt's answer places the obstacle to broader Cowork rollout in governance and identity setup. Interest from senior technology and security leaders was, by his report, already high; what Quantium was working through was how to reconcile Cowork's greater capability with the trust it owes, starting with role definitions that administrators must create.